Priya is building a tool for a property management firm that sends move-out photos to Claude on Amazon Bedrock. Her conversation already holds 14 photos from earlier turns, and a tenant has just uploaded 10 more. She wonders whether the count resets with each new message.

It does not. According to the Claude Academy course "Claude with Amazon Bedrock", the limits for images are:

- Up to 20 images, counted across all messages in a single request
- A maximum image size of 3.75MB
- A maximum height or width of 8000px

Her request would carry 24 images, four over the limit, so she needs to leave some out or spread them over separate requests. She should also check each file before sending it, since a photo above 3.75MB, or wider or taller than 8000px, falls outside the limits.